Voice mode, in which you speak to Claude and Claude replies aloud, works in any conversation in the new Claude experience, including conversations where Claude is working on a task. Claude Cowork is different. It offers dictation, which turns your speech into text so you can enter prompts by talking, but voice mode isn't available there.